**Q: My desktop driver class is written. How do I hand it to the tool runner in the Anthropic TypeScript SDK, and will the runner clean it up afterwards?**

Construct the driver and put the instance in `tools` of the beta tool runner. The runner never closes the desktop, so do that yourself in a `finally` block. Below, `MyDesktop` is your subclass of `BetaAbstractComputerToolset20260801` (the base class for the computer toolset), `backend` is whatever reaches your desktop, and `confirm` is your function that approves each call.

```ts
import Anthropic from '@anthropic-ai/sdk';
import { MyDesktop, confirm } from './my-desktop';

const desktop = new MyDesktop(backend, { confirm });
try {
  const runner = new Anthropic().beta.messages.toolRunner({
    model: 'claude-sonnet-5-6',
    max_tokens: 1024,
    tools: [desktop],
    messages: [{ role: 'user', content: 'Open the calculator and compute 17 * 23.' }],
  });
  for await (const message of runner) console.log(message);
} finally {
  await desktop.close();
}
```